# Worked example: Correction and Warning under the claude-tag-plugins Code of Conduct

This hypothetical case applies the Code of Conduct of the GitHub repository anthropics/claude-tag-plugins.

**The first incident.** A contributor receives criticism of a commit and answers with inappropriate language in a community space. The Code applies within all community spaces. It would apply equally in a public space if the contributor were officially representing the community there, such as through an official e-mail address, an official social media account, or an appointed role at an online or offline event.

**Level 1, Correction.** Suppose community leaders deem the language unprofessional or unwelcome. The matching consequence is a private, written warning that makes clear the nature of the violation and explains why the behavior was inappropriate. The leaders may also request a public apology.

**The behavior that the Code favors.** Its examples of positive conduct describe a better response: accept constructive feedback gracefully and give it in turn, respect differing opinions, viewpoints and experiences, and show empathy and kindness. After a mistake, that means accepting responsibility, apologizing to those affected and learning from the experience. The focus belongs on what is best for the overall community and not just for individuals.

**Level 2, Warning.** Suppose instead that the leaders treat the conduct as a violation at the second level, which covers a single incident or a series of actions. The contributor gets a warning with consequences for continued behavior and must not interact with the people involved for a specified period. That restriction includes unsolicited interaction with those enforcing the Code, and it covers external channels like social media as well as community spaces. If the contributor violates these terms, a temporary or permanent ban may follow.